Priya, a QA engineer, has test machines that she reaches over VNC, and she wants Claude to look at the screen and click through an installer. She expected to declare a separate tool for every mouse and keyboard action.

The beta computer toolset in the Anthropic TypeScript SDK covers this need. `computer_toolset_20260801` is one entry in the request's `tools[]` array, and that entry gives the model a whole family of desktop tools, including `screenshot`, `left_click` and `type`. The SDK's identifiers call these tools "members".

Installing the SDK does not connect Claude to any machine, because no desktop driver ships with it. Priya writes the driver herself: she subclasses `BetaAbstractComputerToolset20260801`, imported from `@anthropic-ai/sdk/helpers/beta/toolsets`, and implements the tools that her VNC backend supports.